**Decision Guide: Does Noteplan Cover What You Need?**

Noteplan is a Claude marketplace plugin, listed at claude.com/marketplace/plugins/noteplan as an MCP server for interacting with the NotePlan app on macOS. The questions below compare common needs with what its listing claims.

*Do you use NotePlan on macOS?* That app on that operating system is what the server is described as working with, so this question comes first.

*Do you need to find material spread over many notes?* The listing says that search extends across all notes. It names two kinds of filter for the purpose, full-text filters and property filters.

*Does your work involve appointments or reminders?* Managing calendar events and reminders is among the listed abilities, and the listing attributes it to native macOS integration.

*Do you want to control parts of NotePlan beyond the notes themselves?* The listing states that the server can control three such things: NotePlan's plugins, its themes and its templates.

*Do you want to know where the operations run?* On this point the listing says that all operations run locally on the user's device.

Each answer here reports what the Noteplan listing says about the server. A user whose needs match these points can add the plugin through the listing's "Add to Claude" link.